**How does Anthropic know which of our organizations are allowed to have Enterprise Frontier Safeguards, as far as health data goes?**

You confirm it yourself. In the Verification Portal (https://portal.anthropic.com), you state which organizations don't process protected health information (PHI). The confirmation is usually part of creating or linking an organization in the portal, so pay attention during those steps.

That answer matters because, on Claude Platform, accepting the terms for Enterprise Frontier Safeguards (EFS, in beta) gives access only to organizations that don't process PHI. Having a Business Associate Agreement (BAA) with Anthropic makes no difference to this rule. Anthropic keeps a record of your confirmation, and only Anthropic support can remove it.